Waiting for a customer to answer questions about a request for quote often takes days and is usually the longest single stretch in quote turnaround. An inquiry therefore has to be resumable. Steps 1–6 of intake run when the RFQ arrives, the work pauses, and any answers come back in at step 2, the extraction step, after which the recommendation is scored again. Both the description of the wait and this design come from `customer-inquiry-intake`, the skill that opens the RFQ-to-quote chain in Anthropic's Claude for Manufacturing plugin.